To keep a sheet-music conversion agent offline, a developer added the line "do not look anything up on the internet" to its system prompt. The agent only transposes notation files between keys, and a configuration setting would express the intent more directly.

Claude Managed Agents (beta) lets the two web tools in the agent toolset, web fetch and web search, be switched off individually. In the Anthropic C# SDK each has an entry in `Configs`:

```csharp
var toolset = new BetaManagedAgentsAgentToolset20260401Params
{
    DefaultConfig = new() { PermissionPolicy = new BetaManagedAgentsAutoPolicy() },
    Configs =
    [
        new BetaManagedAgentsWebFetchToolConfigParams { Enabled = false },
        new BetaManagedAgentsWebSearchToolConfigParams { Enabled = false },
    ],
};
```

Passing `Tools = [toolset]` to `client.Beta.Agents.Create` yields an agent with both web tools disabled. Turning off both takes two entries, one per tool. Web fetch and web search should be enabled only when a job needs the web, which transposing music does not.